To rank risks across agents and tools, a security team first needs to know what appears in its Claude Enterprise chats: exposed sensitive data, OWASP LLM and agentic AI violations, or other agentic security threats. Inspecting chat interactions for those findings is the job of Radware Agentic AI Protection, which reads them through the Claude Compliance API. The organization's Primary Owner has to enable that API before the integration can be connected.